Under the BAA, the Business Associate Agreement that an organization signs with Anthropic for HIPAA-ready Claude API access, some fields are not expected to contain protected health information (PHI). They are workspace names, user information (name, email, phone number), billing data, and support tickets. PHI on the Claude API typically appears elsewhere, in prompts, responses, attached files, and the file names or metadata associated with message content.